**What does the Claude Code Base Action give back to later steps once it finishes? I want to check whether it succeeded and maybe continue the conversation afterwards.**

The Claude Code Base Action (`anthropics/claude-code-base-action`) produces four outputs:

- `conclusion` reports the execution status of Claude Code, either 'success' or 'failure'.
- `execution_file` is the path to the JSON file that contains the Claude Code execution log.
- `structured_output` is a JSON string holding the structured output fields, produced when `--json-schema` is provided in the `claude_args` input.
- `session_id` is the Claude Code session ID.

To check the result, read `conclusion`. To continue the same conversation later, use the value of `session_id` with the `--resume` flag.